Priya runs IT for a logistics group that has bought two smaller firms. Each firm signs its staff in through a different login system, and her team avoids rolling out anything still labeled beta. She wants to know whether the group's Claude organizations can now be run from one place.

Anthropic's Claude changelog announced that centralized management is out of beta and generally available. The same announcement includes support for more than one identity provider per company. An identity provider is the system that verifies staff when they sign in, so Priya's group can have more than one. Centralized management places a parent organization above a company's Claude organizations. It is available on Enterprise plans on the web, and setup starts at admin.claude.com.